**How to Keep Ownership and Scope Current on a Human-Agent Team**

Claude Academy's course on building effective human-agent teams includes a short checklist for a team's first two weeks, under the advice to start soon but start small. This how-to combines three of its items (the roster, the weekly retro and step-by-step trust) into a routine for a team of people and AI agents.

**Write the roster**

1. Ask the agent to propose a list of the team's recurring jobs from what it can read.
2. Review the proposal as people. The agent suggests the list, and people make the decision.
3. Make sure that every recurring job appears and that each has one owner.
4. Include agents on the roster next to the humans.

**Run a retro at the end of every week**

1. Bring in both humans and agents. The retro, a look back at the week, exists to improve the team's process.
2. Have everyone share what is working and what requires adjustment.
3. Ask the agents on the team to save what was shared so that other agents can use it later.

**Extend trust when the record supports it**

1. Consider each kind of task separately, because trust is extended per kind of task.
2. Ask whether the agent has handled that kind of task well several times in a row.
3. If it has, widen what the agent may do on that task by one step.
4. If it has not, leave the scope of that task as it is for now.

Suppose an agent owns both meeting summaries and status reports. Its summaries have been good several times running, while its status reports have been uneven. The team widens the agent's scope on summaries only.